A pottery studio's developer clicked "save" five times on the glaze-recipe assistant's settings one afternoon, yet the revision number moved from 1 to only 3. She suspects lost writes.

Probably nothing was lost: three of those saves most likely resent values that were already stored. In Claude Managed Agents, an agent's `version` is a sequential integer that begins at 1. It increments only when `POST /v1/agents/{id}` actually alters the agent, and a request that changes nothing returns the current version instead of creating another. The number counts real changes, not requests.

Every version is immutable, and the history is append-only. If version 2 of the glaze assistant listed a wrong firing temperature, it cannot be edited afterwards. The correction goes in as a further update, which produces version 4 and leaves version 2 as it was.